**Is quoting really necessary in a Claude Code runner wrapper? I figured the runner only passes simple flags and IDs.**

Quote everything. In Claude Code self-hosted environments (public beta, Team and Enterprise plans), the arguments and variables the runner passes to your wrapper script or `command` hook can contain characters a shell acts on. Values may hold JSON, whole sentences, or a permission rule such as `Bash(npm run test *)`, and the Slack thread link can contain `?` and `&`. Pass arguments on as `"$@"`, and quote each variable you expand, as in `"${CLAUDE_CODE_REMOTE_SLACK_THREAD_URL:-}"`. The standard last line of a wrapper already follows the rule:

```bash
exec "$CLAUDE_RUNNER_CLAUDE_BIN" "$@"
```

Here `CLAUDE_RUNNER_CLAUDE_BIN` is the path to the runner's own Claude Code binary.